**Worked example: a text-only Zoom RTMS feed fixed to Japanese**

Suppose an application needs only the words of a meeting held in Japanese: what is said and what is typed in chat. The values below come from the RTMS media-types reference in the partner-built Zoom plugin for Claude.

**Selecting the media.** Zoom RTMS media types are bitmask values joined with bitwise OR: Audio 1, Video 2, Screen Share 4, Transcript 8, Chat 16, and All 32 for every media type and event. Real-time speech-to-text plus in-meeting chat messages is `8 | 16`, which equals 24, and the data arrives on the `transcript` and `chat` events.

**Setting the format.** Both streams are JSON text, content type 5 (MEDIA_CONTENT_TYPE_TEXT).

**Fixing the language.** RTMS transcription supports 36 languages, each with an ID. The common ones are English 9, Chinese (Simplified) 4, Chinese (Traditional) 5, Japanese 20, Korean 21, Spanish 28, French (France) 13 and German 14. The `src_language` field holds the requested language. Language Identification, controlled by `enable_lid`, is enabled by default and switches languages automatically, so forcing Japanese takes both fields:

```javascript
const mediaParams = {
  transcript: {
    content_type: 5,
    src_language: 20,  // Japanese
    enable_lid: false
  },
  chat: {
    content_type: 5
  }
};
```

If automatic language switching were wanted instead, `enable_lid` would stay enabled.

**Reading the result.** A transcript message identifies the speaker, carries the text and a timestamp, and sets `is_final` to true when the segment is finalized:

```json
{
  "user_id": "user_id",
  "user_name": "Speaker Name",
  "text": "Transcribed text content",
  "timestamp": 1234567890,
  "is_final": true
}
```